An amateur rugby club's travel helper passes requests to an airline search function that needs a destination, a proper date and, if given, a whole-number head count of at most ten. A hand-written checker rejects values like `"two"` and asks again.

Strict tool use on the Claude API moves those rules into the tool definition. In the Python SDK:

```python
import anthropic

client = anthropic.Anthropic()
response = client.messages.create(
    model="claude-opus-5-6",
    max_tokens=1024,
    messages=[{"role": "user", "content": "Find flights to Dublin on June 1, 2026 for 8 players"}],
    tools=[
        {
            "name": "search_flights",
            "strict": True,
            "input_schema": {
                "type": "object",
                "properties": {
                    "destination": {"type": "string"},
                    "departure_date": {"type": "string", "format": "date"},
                    "passengers": {
                        "type": "integer",
                        "enum": [1, 2, 3, 4, 5, 6, 7, 8, 9, 10],
                    },
                },
                "required": ["destination", "departure_date"],
                "additionalProperties": False,
            },
        }
    ],
)
print(response)
```

`"strict": True` sits at the top level, beside `name` and `input_schema`. The `required` list makes two fields mandatory, the `enum` limits `passengers` to the integers 1 through 10, and `"additionalProperties": False` shuts out extra keys. The input follows this schema when the stop reason is `tool_use`.